**A plugin's server vanishes without an error**

Aisha packages her team's database tools as a Claude Code plugin. Its `.mcp.json` file lists two MCP servers, yet after installation only one shows up and nothing explains where the other went. She has been comparing the two entries line by line.

Running the plugin validator is quicker:

```
claude plugin validate
```

Claude Code 2.1.281, released on September 23, 2026, added MCP server checks to this command. It reports three kinds of problem: `.mcp.json` entries that would be silently dropped at load, `${user_config.*}` references that were never declared, and insecure URLs. The first check matches Aisha's symptom, since it reports an entry that loading would discard without a word. She can confirm with `claude --version` that her installation is new enough to include the checks.